The CDK-first deployment flow of the archived riv2025-long-horizon-coding-agent-demo reorganized the build phases given to its coding agent. The old "Phase 2: Infrastructure + Backend" became two parts. Phase 2a has the agent write AWS CDK code plus stub handlers, then commit and push. Phase 2b has it poll SSM deploy-state, the deployment status record in AWS SSM, until it shows succeeded, and then implement the full handlers. Phase 3 explicitly wires `VITE_API_URL` by reading the API URL from SSM deploy-state and creating `frontend/.env`.